A developer who maintains internal documentation for a forecasting group has to write down every action that a new economic data add-on makes available to Claude. He needs the exact names, spelled correctly, so that colleagues can recognize them.

The add-on is Macrobond Assist, a plugin in the Claude marketplace that connects Claude to licensed macroeconomic time series. Its listing names 12 tools, the individual functions that the plugin provides to Claude.

Six of them start with `fetch_`: `fetch_all_vintages`, `fetch_entities`, `fetch_nth_release`, `fetch_observation_history`, `fetch_series` and `fetch_vintage_series`.

Three start with `get_`: `get_attribute_information`, `get_instructions` and `get_revision_info`.

The remaining three are `list_attribute_values`, `search_entities` and `suggest_search_phrase`.

Grouping the Macrobond Assist tools by prefix gives him an easy check on his copy: six plus three plus three should total 12 entries.